**Q: What do I need in order to run the Claude Cookbook notebook "Context engineering: memory, compaction, and tool clearing"?**

The Python notebook, published March 20, 2026, needs three things. First is an Anthropic API key set as `ANTHROPIC_API_KEY` in your environment or a `.env` file:

```
ANTHROPIC_API_KEY=your-key-here
```

Second is Python 3.11+ with three packages:

```
%pip install anthropic python-dotenv matplotlib
```

Third is `research_corpus.py` alongside the notebook. It is included in the repository and defines `CORPUS`, a dict of eight synthetic review documents. If you run from the cookbooks repo, set your working directory to `tool_use/context_engineering` first. The published run used anthropic SDK 0.84.0 with this client and model:

```python
client = anthropic.Anthropic()
MODEL = "claude-sonnet-4-6"
```